**Q: I've always assumed a `'Bash'` matcher only ever sees Bash commands. Why did my callback just receive a Monitor command?**

That assumption holds only for older versions. With a `'Bash'` matcher, Claude Agent SDK hook callbacks run for Bash commands. On Claude Code v2.1.314 or later, they also run for Monitor commands on two events: `PreToolUse` (a tool call is requested) and `PermissionRequest` (a tool call needs a permission decision).

What your callback can do there is limited. It can deny a Monitor command, but it cannot approve one. A deny rule written for shell commands can therefore stop Monitor commands too, while an approval from the same `'Bash'`-matched callback doesn't approve a Monitor command.